Managed Agents keeps interleaved thinking always on. Interleaved thinking is the reasoning that Claude can do after a tool returns and before its next call or answer. It belongs to adaptive thinking, and Managed Agents sets adaptive thinking itself, so an agent on a listed model such as Claude Opus 5.5 has the feature without the developer enabling it. The Messages API differs slightly: there the feature is on by default. Claude Opus 4.5 and Claude Haiku 4.5 are not listed for Managed Agents.